After retiring from accounting, a man set himself the goal of reading through the Quran slowly. He likes asking questions as he goes, but he also wants something to read from, so that his study is more than a string of separate answers.

Quran.ai, a plugin in the Claude marketplace, includes a reader for this. Its listing says that the plugin comes "with an interactive AI-powered Mushaf reader." A Mushaf is the written copy of the Quran, so the reader is the part of the plugin meant for the text itself. It is offered alongside the plugin's other listed features: responses grounded in verified Arabic Quran text, translations and authentic tafsir (commentary), plus language analysis. For his reading plan, the same plugin therefore supplies both a reader and answers to his questions about the Quran.